Fatima has twenty minutes between meetings to review a long spec that Claude Cowork is about to draft for her payments team. Every paragraph of a polished draft can look equally settled, and she can't tell which parts deserve her attention first.

She can ask Cowork to mark its own uncertainty by adding one phrase to her prompt for the PRD (product requirements document):

```
flag anything you're not confident about
```

The flags show her where to look first when she reviews the draft, so her limited time starts on the shakiest parts. This matters because Cowork fills gaps with reasonable guesses. The flags set the order of her review and do not replace it: before the PRD goes to design review, she still reads the goals and non-goals against her interview answers and checks the open questions.